**The MCP admin form has boxes for "agent IDs" and "workspace ID". Our session includes an inline agent. What ID do I list for it, and is the workspace option narrower?**

An inline agent needs no entry of its own: with workload authorization grants in Claude Managed Agents (beta, available by request), it uses the identity of the session's agent. For agent IDs, include every agent that calls the MCP server in a multiagent session.

The workspace option is broader, not narrower. Enter the ID of the workspace where the sessions run, and understand that it covers every agent in that workspace, including ones created later. Which of these IDs you need to supply depends on the MCP server.